A map from each capability to its connector, a standing policy for paging criteria, routing and severity, and a living incident log are all created during setup rather than copied in. They land as `STACK.md`, `ONCALL.md` and `lessons.md` respectively, at the root of the repository. The same setup run also emits `paging-log.md`, `alert-coverage.md` and `eval/replay-results.md`, bringing the total to six generated files in Anthropic's On-Call Kit.